**Which key do I need to upload a plugin version?**

*Claude Enterprise, scripting plugin releases. What credential and scope?*

An Admin API key that carries the `write:plugins` scope. That is the credential accepted by Create Plugin Version, the Claude Plugins API endpoint at `POST /v1/organizations/plugins/{plugin_id}/versions` that adds a version to a Plugin your organization owns. Before running your release script, confirm both parts: the key is an Admin API key, and `write:plugins` is among its scopes. In cURL the key goes in as a bearer token:

```bash
-H "Authorization: Bearer $ANTHROPIC_API_KEY"
```

Keep in mind that the Plugins API serves Claude Enterprise organizations only, excluding Claude Platform (Claude Console) organizations and those with HIPAA readiness enabled.